**I noticed the Sociétés & SIREN plugin on the Claude marketplace pulls from France's national business register. So it's run by the French government, right?**

No, that mixes up where the data originates with who supplies the plugin. The company data is drawn from the National Business Register (Registre National des Entreprises, or RNE), but the Contract-Factory — Sociétés & SIREN plugin and its data are provided by Contract-Factory. The English listing calls Contract-Factory "a French company-formation platform", and the French text describes it as a "plateforme française de création et de gestion de sociétés", meaning a French platform for creating and managing companies. So the register is the origin of the records, and Contract-Factory is the provider that offers them through the plugin.